A product manager signs in at claude.ai on a conference room computer to show two things Claude built for him. The tracker from September opens, but the one from July is nowhere to be found. Both are artifacts from Claude Cowork, and the creation date decides where each is available.

Artifacts created on or after August 19, 2026 are available on the Claude Desktop app and on the web. Live artifacts created before that date are available on the desktop app only. His July 2026 tracker is a live artifact from before the cutoff, so he needs to open it in Claude Desktop, for example by bringing his laptop to the meeting. The September 2026 artifact works in either place. His phone isn't a fallback, because mobile isn't among the surfaces for either kind.